A developer on a mobile app's backend has her build set to pull the newest version of every library the moment it appears, and a colleague asks whether that is safe. For routine dependency updates, Anthropic's December 18, 2026 post "Seven security projects for defenders to start now" advises against it. The recommendation is to pin versions and wait a reasonable period of time before adopting a new release. The reason is that taking every release immediately can automatically ship a compromised package. Before upgrading, she should also scan dependencies for known risks with a Software Composition Analysis (SCA) tool. This waiting advice covers routine updates. The same post lists security fixes to dependencies among the changes that teams should pre-approve so they can ship without slow processes like change boards.